**Linking Claude API spans to my traces over raw HTTP in C#**

*We call the Claude API from C# with our own HTTP code. A colleague says that we have to adopt the Anthropic SDK to connect API spans to our OpenTelemetry traces. True?*

No. With raw HTTP or another client, you inject the active span's trace context (the data identifying your current trace and span) into the request headers yourself:

```csharp
new TraceContextPropagator().Inject(
    new PropagationContext(Activity.Current?.Context ?? default, Baggage.Current),
    request,
    (carrier, key, value) => carrier.Headers.Add(key, value));
```

`request` is your outgoing request, and the lambda adds each key and value to its headers. `Activity.Current` is the active span, and the expression falls back to `default` when there is none. `TraceContextPropagator` and `PropagationContext` come from `OpenTelemetry.Context.Propagation`, and `Activity` comes from `System.Diagnostics`.